**Turning away requests from unconfigured copies of Claude Code**

Hana runs the gateway that her company's Claude Code requests pass through. Some support tickets turn out to come from laptops that never picked up the company configuration, and she only finds out after a long exchange about which machine and which client sent a request.

Two gateway additions in Claude Code 2.1.340 (December 8, 2026) fit her problem. The first was the gateway setting `managed.require_loaded_settings`, which refuses requests from people whose Claude Code hasn't loaded the organization's settings. With it in place, an unconfigured laptop is refused at the gateway.

The second addition was to the gateway's audit events: the release added sign-ins, along with each request's IP address and user agent. Hana can read the address and client of a request from those events when she troubleshoots a ticket.